**With TLS ending at our load balancer, which certificates do I use when the self-hosted Agent Proxy setup asks for `tls.crt` and `serving-ca.crt`? Do I regenerate everything?**

No, only those two change. Behind a TLS terminator, use the terminator's certificate wherever a step checks or installs `tls.crt`, and the CA that signs that certificate wherever a step uses `serving-ca.crt`. The certificate must still name the host that runners use to reach the proxy.

The interception CA stays as it is. That is the separate CA with which Claude Code's self-hosted Agent Proxy (beta) signs a certificate for each host that a session reaches. If a public CA signed the terminator's certificate, runners need nothing added to their system CA bundle for it.